**Will my MCP App's BroadcastChannel messages leak into the user's other Claude conversations?**

Not by default. `BroadcastChannel` is same-origin only, so a message travels only as far as the widget iframe's origin extends. That reach depends on whether you set `_meta.ui.domain` on your UI resource. Without `ui.domain`, which is the default, Claude derives the iframe origin from the conversation and the connector. A broadcast is then scoped to a single conversation and reaches the other widget instances from the same connector there.

The answer changes with a fixed `ui.domain`, because the origin can then be shared across conversations and tabs for your connector.